Two hospitality clients use the same guest-messaging product on Microsoft Foundry, one with Azure hosting and one with Anthropic hosting. The developer keyed a "models that can decline" lookup on the word Foundry alone, and it gives the Azure client too many names.

The lookup needs the hosting as part of its key. It describes classifier refusals in the Messages API: HTTP 200 responses with `stop_reason` set to `refusal`, returned when a safety check declines a request. Microsoft Foundry (hosted on Azure) lists five models: Claude Opus 5.5, Claude Opus 5, Claude Sonnet 5.6, Claude Sonnet 5.5 and Claude Haiku 5.5. Microsoft Foundry (hosted on Anthropic) lists those five and seven more: Claude Opus 5.6, Claude Fable 5.2, 5.1 and 5, and Claude Mythos 5.2, 5.1 and 5.

The status is Available under both hostings, and in both the product checks `stop_reason` before sending a guest any text.